The tres-settings-management skill in the TRES Finance plugin for Claude Code gives Claude a six-step workflow for changing organization settings. Claude is told first to read the current values of the settings being changed, then to show the user a before/after comparison table. The third step is a warning if any high-risk settings are involved, and the fourth is asking for approval. Only then does Claude execute the mutation, and the last step is confirming the change by showing the values that the mutation returned.